**Token counting, caching and the beta context features**

Token counting and prompt caching are the context-related features without a beta label on Claude Models on Google Cloud (Anthropic managed), the Anthropic-run Claude API reached through a Google Cloud project. Caching covers the default 5-minute duration, a 1-hour duration, automatic caching, explicit cache breakpoints and cache diagnostics. Five other features are in beta: context editing, on-demand compaction, threshold compaction, message threads and Resumable Messages.